`zoom-meeting-sdk-android` is a skill in the partner-built Zoom plugin for Claude, which is kept in Anthropic's GitHub repository `anthropics/knowledge-work-plugins`. Its file is `partner-built/zoom-plugin/skills/meeting-sdk/android/SKILL.md`. The skill is meant for building native Android apps that have Zoom meetings embedded in them through the Zoom Meeting SDK for Android. The plugin around it describes itself as a Claude plugin for planning, building and debugging Zoom integrations.